Keeping a model-written file reviewable after an eval of a Claude app takes two actions from the runner in the claude-api skill's format. It first stores the file beneath the directory of the variant being tested, for instance as `baseline/out/case_3.html` for the baseline. It then ties that path to the assistant message responsible for the file in the case's trace, as shown here:

```json
{"role":"assistant","content":"...","attachments":[{"kind":"html","ref":"baseline/out/case_3.html"}]}
```

The list that holds this link is the turn's `attachments` array.